After someone at a brewery group adjusted plugin availability by hand, the operations team wanted a list of plugins that have their own company-wide setting and a list of those still following a shared default.

Two fields in the Claude Enterprise Plugins API supply this for organization-owned plugins. `organization_installation_preference` holds the organization-wide installation value, such as `required`. `organization_installation_preference_inherited` tells whether that value comes from the default of the plugin's marketplace.

Member-owned plugins, which live in a member's personal marketplace, have `null` in both fields and belong on neither list. The report can leave them out by filtering the request:

```
GET /v1/organizations/plugins?owner_type=organization
```

This request takes an Enterprise Admin API key with the `read:plugins` scope.